**Porting Notes: Moving One Claude Agent Across SDK Languages**

A team that rewrites a custom-tool agent in another language should check three things first: whether the target SDK has the tool runner, how MCP tools get in, and where the approval gate lives. The tool runner is the beta SDK helper that drives the tool-use loop on the Claude Messages API.

**Runner support.** Python, TypeScript, Java, Go, Ruby, PHP and C# all have the runner in beta. A Rust port needs a manual agentic loop, in which your own code calls the API and returns tool results.

**MCP tools.** Each of those seven SDKs can turn an MCP server's tools into runner tools, so a port between them needs no custom adapter.

**Approval gates.** This part ports worst. The manual loop is the recommended home for human-in-the-loop approval. An agent that stays on the runner has one technique that works in every SDK: check for approval inside the tool's run function and return a "user declined" result instead of executing.

The other technique is a take-over, where you inspect the call in the yielded message and then send the assistant message and a `tool_result` for every call yourself, with a limit on the number of turns. Its effect depends on the language. In Ruby it looks like this, inside `each_message`:

```ruby
runner.feed_messages(
  { role: "assistant", content: message.content },
  { role: "user", content: tool_results }
)
```

That stops the function in Ruby, though `max_iterations` doesn't count those turns, so you count them yourself. A line-by-line translation to Python or C# fails to block anything, because the function still runs after a take-over there. Go has no take-over at all. For those three targets, move the gate into the tool function before porting.